# Glossary: five terms to know before adopting Claude Fable 5.2

**Prefix check.** The Claude API tests whether anything ahead of a thinking block (the `system` prompt, the `tools`, or an earlier message) has changed since the model produced that block. Claude Fable 5.2 and Claude Mythos 5.2 answer a failed check with a 400 error. Code that assembles its own `messages` array can find out whether it edits history by running the test in the prefix check section of the Claude Fable 5.2 and Claude Mythos 5.2 migration guide.

**Model switch.** This is any point where a router or fallback hands a conversation to a different model. Most models can't read the thinking blocks that Claude Fable 5.2 writes, so the reasoning carries over on some switches and is lost on others. Look up every switch that your system can make.

**Computer use toolset.** `computer_toolset_20260801` is what Claude Fable 5.2 requests declare in place of the earlier `computer_20251124` tool. The earlier tool draws a 400 error from Claude Fable 5.2 on all platforms other than Amazon Bedrock.

**Executor and advisor.** These are the two model roles in the advisor tool. One model ID, `claude-fable-5-2`, may occupy both at once. When the executor is Claude Fable 5.2, the single alternative for the advisor's `model` is `claude-mythos-5-2`, which is open only to organizations verified through Anthropic's verification programs.

**Effort sweep.** The effort parameter controls thinking depth, and a sweep runs the same evals at several effort levels. It belongs in the eval rerun that closes a migration from Claude Fable 5.1. Begin it at `high`, the default for Claude Fable 5.2.